The gap between a helpful template and release notes ready to publish was Anthropic's way of showing why connecting tools to Claude matters. The template, in Anthropic's July 14, 2025 example, is what the prompt "write release notes for our latest features" might return. The publishable version follows from the prompt "write release notes for our latest sprint from Linear," because Claude can then draw on real tickets. That second result depends on first connecting Claude to Linear, the tool Anthropic chose for this comparison when it introduced the Claude connectors directory.